`claude plugin update` does more than fetch newer versions of a Claude Code plugin. When the plugin is already at its latest version, the command can also retry a dependency install that was left unfinished in the plugin's cached copy. A failed retry prints `Failed to update plugin "formatter@my-marketplace"` together with the reason and exits with code `1`. Before v2.1.287, the command skipped this retry and reported the plugin as being at its latest version.

```bash
claude plugin update formatter@my-marketplace
```